Claude for Government Desktop, Anthropic's desktop application for public sector teams, gives administrators three kinds of control. They can set defaults, they can allocate and control spending across departments, and they can track usage per user and per model. Anthropic listed these abilities on July 7, 2026, in announcing the public beta of Claude Code and Claude Cowork there.